An editor at a newsroom opens the style notes kept by the drafting agent, spends ten minutes revising them in an internal tool, and saves. Meanwhile a running session had added a line to the same file, and the save wiped it out.

The notes are a memory in a Claude Managed Agents memory store, a collection of text documents that persists across sessions (public beta). Both the agent and the host application can write to it. To read, modify and write back without clobbering a concurrent writer, `client.beta.memory_stores.memories.update` in the Python SDK accepts a `precondition`. This is optimistic concurrency: the write succeeds only if the content still matches what was read.

The only supported precondition type is `content_sha256`. The tool keeps the hash from the editor's initial read and sends `precondition={"type": "content_sha256", "content_sha256": mem.content_sha256}` on save. A mismatch returns `409`.